Fiona Fung, Leader for Engineering and Product for Claude Code and Cowork, gave a recorded Code with Claude session on running an AI-native engineering org. In the talk, Fung walks through how the bottlenecks changed at Anthropic, and three areas are named: review, ownership and hiring. The session also covers the norms that Anthropic rewrote so that it could keep shipping.